# Five assumptions to retire on self-hosted Claude Managed Agents 0.20.0

Teams that built against 0.18.0 or earlier may rely on behavior that release 0.20.0 changed. Each row pairs an old assumption with what the release did.

| Assumption | What 0.20.0 changed | Response |
| --- | --- | --- |
| "A runaway turn halts at 500 model replies." | Turns that call sandbox or custom tools lost that stop and can run without a limit. | Put a session budget on every unattended session. |
| "A workflow starts only when someone requests it." | Agents with the `multiagent` type `multiagent_20261001` became able to start a run unasked, and a run can launch up to 1,000 agents. | Limit what a run spends if workflows stay on. |
| "The agent can fetch any URL we mention." | `web_fetch` began accepting URLs from certain sources only. | Move a URL from elsewhere, such as a system prompt, into a user message. |
| "One request can carry the whole event backlog." | More than 50 events in a request returns a `400` error. | Split the batch. |
| "Our old admin binary still works." | Its `find-message` command fails. | Switch to `cma-server-admin` from the new archive. |

Two details affect cost estimates. A session budget's amount is expressed in cents, so "500" means $5. Each `web_fetch` call also started making an additional model request, and your inference provider bills for it.